Anthropic's adversarial prompt injection testing of Claude in Chrome, reported on August 25, 2025, covered 123 test cases representing 29 different attack scenarios. Prompt injection means hiding malicious instructions in content an AI reads. Without Anthropic's safety mitigations, browser use showed a 23.6% attack success rate when deliberately targeted by malicious actors. All of the red-teaming and safety evaluations were conducted in the extension's experimental "autonomous mode."